**Does Claude usage help meet a promised Google Cloud spend?**

A video game studio has agreed to spend a set amount with Google Cloud. Its tools programmer wants Claude to draft dialogue for side characters, and the finance lead asks whether that money would count toward the agreement or sit outside it.

Claude Models on Google Cloud (Anthropic managed) fits the studio's position. It is the Claude API, run by Anthropic and reached through a Google Cloud project, and it bills through Google Cloud Marketplace. For a customer with a Google Cloud spend commitment, usage counts toward that commitment the way other Marketplace purchases do. The finance lead can treat it like the studio's other Marketplace purchases.

To start, the programmer finds the **Claude Models on Google Cloud (Anthropic managed)** listing in Google Cloud Marketplace and clicks **Subscribe**, which requires purchase permission on the billing account.